Counting how many positions a turn adds can explain repeated full cache writes on the Claude API. A run of parallel tool calls counts as a single position. Once one turn appends more than 20, the earlier prompt cache entry is out of reach, and the whole conversation gets written again on every request, with no byte of difference in the payloads to blame. The limit responsible is the 20-block lookback window.